**Q: I assumed I'd still have to write the prompts and handle errors myself when building an AI-powered artifact in Claude. Is that how it works?**

Anthropic describes it differently. In its July 25, 2025 article "Build and share AI-powered apps with Claude," Anthropic says that Claude takes care of technical details like prompt engineering, error handling, and orchestration logic, so the creator can focus entirely on bringing the idea to life. Your part is describing the app and giving feedback, while Claude writes the code for the artifact in the Claude app. You can still see and modify that code if you want to change how it works.